**Q: I added a service account to a workspace with `Add(ctx, workspaceID, ...)`, so taking it out is `Remove(ctx, workspaceID, ...)`, isn't it?**

Not on the Anthropic Go SDK's beta sub-service `client.Beta.Organization.Workspaces.ServiceAccounts`. There, `Get` (GET), `Update` (POST) and `Remove` (DELETE) address one entry at /v1/organizations/workspaces/{workspace_id}/service_accounts/{service_account_id}, and their positional string argument is `serviceAccountID`, not `workspaceID`. A params struct comes after it. `Get` and `Update` return `*anthropic.BetaServiceAccountWorkspaceMember`, and `Remove` returns `*anthropic.BetaOrganizationWorkspaceServiceAccountRemoveResponse`.

```go
// params is an anthropic.BetaOrganizationWorkspaceServiceAccountRemoveParams value
removed, err := client.Beta.Organization.Workspaces.ServiceAccounts.Remove(ctx, serviceAccountID, params)
```

On this sub-service, only `Add` and `List` take the workspace ID in that position.